**Q: Writing a "disconnect billing" button handler for our SaaS app. Which Anthropic host does it call, and can it drop a single connection?**

You have two back-end choices with Linked billing, part of Claude Platform OAuth. One is a revocation request to `auth.claude.com`. The other is the Claude API's unlink endpoint, `POST /v1/user_profiles/{id}/unlink`, on `api.anthropic.com`.

A connection is the record that ties a customer's Claude organization to their user profile in your organization. To end exactly one, use the revocation request with its `connection_id`. That request can also end all of your app's connections on a profile. The unlink endpoint has no single-connection option: it always ends every connection that your app has on the profile.

Claude Platform OAuth is a Beta Service, so endpoints, parameters and behavior can change, and it might not be suitable for production use.